**Keeping Claude from changing Microsoft 365 content**

A Team or Enterprise organization may want Claude to read Outlook, SharePoint, OneDrive, and Teams content without sending email or editing files. Achieving that means handling each write tool in the Microsoft 365 connector individually, since write tools are the ones that make changes. The job also extends to any write tool that arrives later. For every one of them, present or future, the limit to choose is **Blocked**.